**Q: How do usage numbers and interview themes help each other, according to Anthropic's product-management plugin?**

A: They work in both directions in the plugin's `synthesize-research` skill. Quantitative data is used to prioritize qualitative findings: a theme that came out of interviews is more important if usage data shows that it affects many users. Qualitative data, in turn, is used to explain quantitative anomalies. The skill illustrates this with a drop in retention, which on its own is just a number, and interviews that reveal the drop happened because of a confusing onboarding change. That retention case is the skill's illustrative example of the technique.